**Conversations that the Claude API cannot keep in a thread**

Some conversations can't be stored by the Messages API, so message threads (beta) never take hold for them. The sign is a pattern: the SDK thread helper resends everything to start a fresh thread, and the very next continue request comes back as `thread_not_found` once more. Left at its defaults, the helper repeats that full replay for every turn. To make it give up on threading for the current turn and the remainder of the conversation, create it with `continue_unthreaded` (Python `unsupported_request_behavior="continue_unthreaded"`).